Suspecting a bad certificate, a developer on an elevator maintenance company's service-history agent is about to generate a new one. The evidence is this command failing with `wrong version number`:

```bash
curl https://<proxy>:8080
```

That result is expected and doesn't indicate a certificate fault. In MCP tunnels on Claude Platform (research preview), the proxy's listener on port 8080 is plaintext WebSocket. TLS happens inside the WS stream, so an HTTPS request sent straight to the listener fails this way.

Verify the tunnel through a Managed Agent or the Messages API instead. A real certificate rejection looks different: when Anthropic rejects the proxy's certificate during inner TLS, the TLS session from Anthropic to your proxy, the proxy logs `tls handshake failed`.